An IT administrator at a design agency has been emailing staff a reminder to decline whenever Claude tries to send a file from outside their project folders to a website. He wants a setting that enforces the rule no matter how each person runs their sessions.

Claude Desktop on third-party (3P) has one. From version 19.39161.0, Claude can upload a file from the device to a page in the built-in browser during a local Code session, and the `allowedWorkspaceFolders` setting limits which files qualify. Once he sets it, Claude Desktop refuses any file that lies outside both the listed folders and the session's own folder. The refusal applies in every permission mode, including Auto mode and bypass permissions mode. This setting doesn't refuse files inside a listed folder or the session's own folder. Under the Enterprise Admin Console, uploads might not be available at all.